**We already push a Claude Code policy via MDM. To block Code Mode, I figured I'd just create server-managed settings holding that one variable and it would layer on top. Any problem?**

Yes, a serious one. When the variable goes into a new higher-ranked source such as server-managed settings, Claude Code by default ignores your existing policy's permission rules and most of its other settings.

To block the experimental Code Mode feature safely, edit the policy you already deploy, whether through MDM or a managed settings file, and add the variable to its `env` block:

```json
{
  "env": {
    "CLAUDE_CODE_EXPERIMENTAL_CODE_MODE": "0"
  }
}
```

If server-managed settings already deliver a policy in your organization, add the variable there as well.